**Usage report view activity types**

`platform_usage_report_claude_code_viewed` and `platform_usage_report_messages_viewed` are activity types in the Claude Compliance API feed returned by `GET /v1/compliance/activities`. The first records that the Claude Code usage report was viewed, and the second records that the messages usage report was viewed. Either can be used as a value of the `activity_types[]` query parameter:

```
GET /v1/compliance/activities?activity_types[]=platform_usage_report_claude_code_viewed
```